Did the proxy pick up the `echo` route from `config/mcp-proxy.yaml`? Its logs answer that in the quickstart stack for MCP tunnels, which are in research preview on Claude Platform. In Windows PowerShell the check looks like this, and macOS or Linux uses `grep` in place of `Select-String`:

```powershell
docker compose logs mcp-proxy | Select-String "route configured"
```

No output may only mean that startup is unfinished, so try again. Success is exactly one `route configured` line.